Status is the third column of the options table that a measured latency search produces for a Claude API workload. That search weighs many possible changes, called levers, on an eval, and the table lists one lever per row. The Status cell states the outcome for its lever and accepts exactly four values: kept, dropped, can't tell, or not tried. The last of these is always accompanied by a reason.